Noor has built an agent with the Claude Agent SDK that answers questions about her company's shipping schedules. It runs well on her laptop, and her manager now wants it running as a service. She has never deployed an agent and would like a guided example that she can step through before designing her own setup.

Anthropic's Hosting cookbook suits that goal. It is a notebook that walks through hosting an agent built with the Claude Agent SDK. Noor can find it on GitHub in the `anthropics/claude-cookbooks` repository, at the path `claude_agent_sdk/07_Hosting_the_agent.ipynb`:

```
https://github.com/anthropics/claude-cookbooks/blob/main/claude_agent_sdk/07_Hosting_the_agent.ipynb
```

The notebook is paired with deployable code in the same repository, so she can move from reading the walkthrough to trying a real deployment.